Subtitle files are large in both directions for a film translation agent: it passes whole scripts into a timing tool and gets long reports back, and its old reasoning piles up too. The developer wants to choose what gets dropped.

Context editing on the Claude API (beta `context-management-2025-06-27`, called through `client.beta.messages.*`) offers two strategy types for `context_management.edits`. `clear_tool_uses_20250919` clears old tool results, and the optional `clear_tool_inputs: true` also clears the `tool_use` parameters, which here are the scripts sent to the tool. `clear_thinking_20251015` clears thinking blocks.

Cleared content is removed, with no summary in its place. Claude Opus 5.6 and Claude Sonnet 5.6 get no warning before tool results are cleared, so the developer tests that they save what they need to memory in time, or lists the tool in `exclude_tools`.